**Q: In my MCP server's RFC 9728 document, what goes in `resource` and `authorization_servers`? Callers are agents in self-hosted Claude Managed Agents.**

Set `resource` to the URL that agents call, and add the exact issuer URL of the authorization server that accepts the deployment's workload authorization grants to `authorization_servers`. With placeholder URLs:

```json
{
  "resource": "https://mcp.example.com/mcp",
  "authorization_servers": ["https://auth.example.com"]
}
```

Serve this metadata at the well-known address. If your `401` response gives a `resource_metadata` address, serve it there as well. Neither location may redirect. A workload authorization grant is the JWT that the deployment signs and trades at that authorization server for the token your MCP server receives.